Claude Opus 5.5 stays persistent through the entire sequence of a learning diagnostic: asking questions until it identifies the person's misconception, rebuilding the explanation from that gap, and creating the artifacts the person keeps. Its writing keeps pace with the sequence. The explanation, the interactive lesson, the workbook and the concept map all maintain a consistent voice, calibrated to the level at which the person actually comprehends the material.